**Does the filename matter for a customer's token file in a sandbox?**

*I named mine `token.json` and put it directly in the config directory. This is Claude Platform Linked billing.*

Both the name and the location need changing. In Linked billing, part of the Claude Platform OAuth beta, each linked customer has an access token that can bill only them. A sandbox keeps that token in `credentials/<profile>.json` under the config directory. Give the `credentials` directory mode `0700` and the file mode `0600`.

The content is JSON with three fields: `type` is the string `"oauth_token"`, `access_token` holds the customer's token, and `expires_at` holds its expiry. In Python:

```python
body = {"type": "oauth_token", "access_token": token, "expires_at": expires_at}
path = config_dir / "credentials" / f"{profile}.json"
```